A plan's usage can be consumed while the Claude app is closed, because requests sent to Claude by a Home Screen widget count against the plan's limits at those times too. Building a widget also counts. After the limit is passed, usage credits are used only if the user has turned them on. Anthropic set out these terms for Claude Home Screen widgets, in beta on Pro, Max, and Ultra plans, on December 14, 2026.